**Curious newcomer: can I read the instructions Haiku 5.5 runs under in the Claude apps? And is a "system card" the same thing?**

You can read them, and the two are separate documents. Anthropic publishes the system prompt that Claude Haiku 5.5 uses on claude.ai and in the Claude apps:

https://platform.claude.com/docs/en/release-notes/system-prompts/claude-haiku-5-5

The system card is a different publication, describing the safety evaluations and deployment decisions for Claude Haiku 5.5:

https://www.anthropic.com/document/claude-haiku-5-5-system-card

Open the first link to see the prompt behind the model on claude.ai and the Claude apps. Open the second for how the model was evaluated for safety and what was decided about deploying it.